**Q: Output of privacy-legal use-case-triage: what do I get back?**

One of four classifications: PROCEED, PIA REQUIRED, DPIA MANDATORY or STOP. A PIA is a privacy impact assessment, and a DPIA is a data protection impact assessment mandated by a regulatory regime. The use-case-triage skill, part of the privacy-legal plugin in Anthropic's anthropics/claude-for-legal repository, delivers the classification together with its reasoning, a conditions table if one is required, and cross-plugin handoffs. When the classification calls for an assessment, the skill also offers to continue into PIA generation.